**Q: I assumed `content` in the response was just a string with Claude's reply. Why is my parser getting a list?**

In a Claude Messages API `Message` response, `content` is an array of content blocks generated by the model, even for a short plain reply:

```json
[{"type": "text", "text": "Hi, I'm Claude."}]
```

Each block carries a `type`, and that value determines which other fields the block has. The types include `text`, `thinking`, `redacted_thinking`, `tool_use`, `server_tool_use`, `web_search_tool_result` and `web_fetch_tool_result`, among others. Loop over the array and branch on `type`. For the written reply, read the `text` string from the blocks whose `type` is `"text"`.